# Troubleshooting: an Owner cannot find people's messages to Claude Tag

**Symptom.** An organization Owner opens Claude Tag admin settings, looks for a log of the messages that people have sent Claude in Slack, and finds none. Searching Slack for an admin view of those messages turns up nothing either.

**Cause.** Nothing is misconfigured. Claude Tag, which is Claude working inside Slack channels, provides no such view. Admins are not shown individual messages to Claude on any page of the admin settings or on any page in Slack. The **Activity** page, which Owners can open, is limited to scheduled work, memory files, and network events.

**Where the record is kept.** Each working session has a transcript, and Anthropic keeps it. A session is the working context in which Claude handles a task, and the transcript of a thread's session holds everything Claude read and said in that thread. The transcript is what lets the session pick up where it left off when someone replies, for as long as the session is kept. Deleting messages or the thread in Slack does not remove them from the transcript.

**How to read transcripts.** Check two things:

1. The organization is on the Enterprise plan.
2. The Compliance API is enabled for the organization.

When both are true, the organization can read Claude Tag session transcripts through the Compliance API. Reading happens through the API, and no admin settings page displays the messages.

**If the conversation happened in a channel the Owner belongs to.** Open the thread in Slack, where it is readable by every member of that channel.